**`rename_session()` on a project's newest session (Python Agent SDK)**

`rename_session()` paired with `list_sessions()` gives a project's most recent session a recognizable title in the Python Agent SDK. `list_sessions(directory="/path/to/project", limit=1)` returns at most one session, the newest. If the list has an item, its `session_id` is passed to `rename_session()` along with the new title. On subsequent reads the title appears in `SDKSessionInfo.custom_title`, a property of the session metadata type.

```python
from claude_agent_sdk import list_sessions, rename_session

sessions = list_sessions(directory="/path/to/project", limit=1)
if sessions:
    rename_session(sessions[0].session_id, "Refactor auth module")
```